**My understanding is that neither per-wallet reallocation nor the loan queue in TRES Finance can be driven by API, since both come from org settings. Is that accurate?**

Yes, that matches the tres-cost-basis skill in the TRES Finance plugin for Claude Code. Per-wallet reallocation is a two-phase process, going from a unified inventory to a per-wallet split. The skill describes it as an internal backend operation triggered by org settings and not directly callable via API. Short position tracking, called the loan queue, is configured at the org-settings level and computed automatically, with no direct API to view or manipulate it. For either topic, Claude is told to point the user to the TRES Finance dashboard or suggest exporting the relevant cost basis report.